Reading the timeline of an academic literature-review agent, a developer spots a block of agent work inside another block with the same name. He wonders whether his observability platform has drawn the same thing twice.

His product runs on Claude Managed Agents with multiagent orchestration on, so a session can have several threads. In an OpenTelemetry trace, a turn on another thread can appear as an `anthropic.session.turn` span nested inside the first turn's span. The nested turn has its own `anthropic.model_request` span, so it is separate work rather than a repeat.

An outer turn might hold, in order, a model request, a tool use, the nested turn, and a last model request. To read either thread alone, he groups spans by `gen_ai.conversation.id`, which holds the session thread ID, and sorts them by start time.